A data analyst named Tomás wants Claude Code to clean survey exports. He has a long Python utility, a document describing every column and a file of worked examples. He worries that bundling all three with his instructions will crowd the conversation before any work begins.

Packaging them as a Claude Code skill, a directory built around a `SKILL.md` instruction file, avoids that, because the two kinds of supporting file are handled differently. Reference files such as `reference.md` and `examples.md` are loaded into context only when they are needed. A utility script such as `scripts/helper.py` is executed, not loaded. Tomás should put the column descriptions in `reference.md`, the worked examples in `examples.md` and the utility under `scripts/`, then point to the files from `SKILL.md` so that Claude knows what each one contains.